"Bundle," in Claude Tag, means a named set of access to your tools. Claude Tag is Claude working as a teammate in Slack, and a Claude Tag Bundle is how it gets access to those tools there. The Claude Tag API, in beta and limited to Claude Enterprise organizations, attaches a Bundle at one of two levels: a Slack workspace or a Slack channel.